Putting a non-ASCII character in a Claude Code plugin marketplace's name, or choosing an official-looking name like `claude-plugins-v2` or `official-claude-plugins`, gets the name rejected. If the marketplace was registered earlier under that name, neither it nor its plugins load any longer. Claude Code treats these cases as impersonation, and the error text is `Marketplace name impersonates an official Anthropic/Claude marketplace`.